Two teammates have opposite problems with Claude Code. Ravi has a session running in the cloud and wants to carry on with it in the terminal on his workstation. Joanna has a session running locally in her terminal and wants to keep working with it from a different device after she leaves her desk.

Each direction has its own Claude Code command. Ravi runs `/teleport`, which pulls a cloud session into the terminal where he types it. Joanna runs `/remote-control`, which lets her continue the current local session from another device.

The way to choose is to ask where the session lives now. A cloud session that should come to this terminal calls for `/teleport`, and a local session that should be reachable elsewhere calls for `/remote-control`.